"this names no fact and no usable classifier" is a refusal that Claude Approvals, the GitHub pull request check that reports who still has to approve, can give for a policy file. Start by checking the name against the facts that a policy can use. If the name has the form `repo/<name>`, confirm that this definition file loads:

```
.claude/classifiers/<name>/def.yml
```

That definition can sit beside the policy file or in a directory above it. Until the refusal is fixed, the whole policy file is unusable.